**Q: First time doing this. Where do I upload our packaged extension for Claude Desktop? I don't see an upload button.**

On a Claude Team or Enterprise plan, go to **Organization settings > Connectors** or **Organization settings > Plugins > Connectors**. The next step has two forms. If the **Allowed extensions** row shows **Upload desktop extension** beside **Add desktop extensions**, select it. If it doesn't, select **Add**, then **Custom**, and then **Desktop**.

Choose the `.mcpb` or `.dxt` file, and Claude shows **Extension uploaded.** The upload has to be done by an Owner or, on Enterprise plans, a member whose custom role sets **Libraries** to **Can manage**. The `name` in the extension's `manifest.json` needs to be unique.